**What is the `whsec_` string the Claude Console showed when I created my Managed Agents webhook endpoint? I figured I could come back and copy it later.**

Copy it right away, because it is displayed only once. That string is the endpoint's signing secret: a 32-byte value with a `whsec_` prefix, generated when the endpoint is created. You need it to verify the signatures on deliveries from Claude Managed Agents webhooks (beta), so store it securely.

Set it as the `ANTHROPIC_WEBHOOK_SIGNING_KEY` environment variable. In the Python SDK, the client reads it from the environment:

```python
import anthropic

client = anthropic.Anthropic()  # reads ANTHROPIC_WEBHOOK_SIGNING_KEY from env
```

With the variable set, `client.beta.webhooks.unwrap()` can check incoming deliveries. Each endpoint has its own secret, so use the one that belongs to the endpoint receiving the traffic.